**When the author of a library skill leaves**

Imagine that an employee builds a skill, gets it into the company's library in Claude, and later departs. The skill remains in the library after that departure, and a plugin would remain there too. The reason is that Team and Enterprise organizations manage this content themselves once it becomes a published item.